**Q: I use Claude Code in Portuguese. Can `/insights` give me its advice in my language? And a teammate wants to know whether it can be switched off.**

The answer is yes to both, since Claude Code 2.1.359 (January 5, 2027). That release changed `/insights` to write its findings and advice in the language you set in `/config`, so choose your language there before running it.

For your teammate: `/insights` became a built-in plugin in the same release, and it can be turned off in `/plugin`.

A third change arrived with these. When `/insights` suggests additions to CLAUDE.md, it began showing where each suggested addition should go.